# Code review: an `otelHeadersHelper` script for Claude Code

`otelHeadersHelper` is the script Claude Code runs to obtain headers for OpenTelemetry export. The submitted version follows, where `fetch-token` is the team's own command.

```bash
#!/bin/sh
TOKEN=$(fetch-token)
echo "Authorization: Bearer $TOKEN"
```

**Blocking: the output format is wrong.** The script has to print a JSON object of string header values on stdout, and this prints a plain line. Suggested change:

```bash
#!/bin/sh
TOKEN=$(fetch-token) || exit 1
echo "{\"Authorization\": \"Bearer $TOKEN\"}"
```

**Check the timing.** The script must exit 0 within 30 seconds. Confirm that `fetch-token` returns well inside that limit.

**Why it matters.** While the script keeps failing, exports fail and the telemetry backend gets nothing from the session. Output that misses the script requirements triggers the same warning as a failed run. The terminal interface shows it as a notification only once per interactive session:

```text
otelHeadersHelper failed; telemetry is not being exported. See /status: exited 1: token service unreachable
```

**How to verify.** In an interactive session, run `/status` to read the failure detail, such as the exit code followed by the script's error output. For `-p` runs, search stderr for a different string: `otelHeadersHelper failed (OpenTelemetry export headers unavailable): <error>`. A log search for the interactive wording `telemetry is not being exported` won't match that line.

**Ownership.** If this script ships through the organization's managed settings, users who hit the warning should ask whoever maintains those settings to fix it.